Two developers build an event-planning agent on the Claude API's beta message types, one in C# and one in Java. Both assemble system messages from the same kind of block list they use for user turns, and both builds fail after upgrading to the SDKs for API version `2026-10-21`.

Beta system messages now have a block type of their own.

In the C# SDK v13, the content class is `BetaSystemMessageParamContent`. It holds either a string or a list of `SystemMessageContentBlock`, and a `List<BetaContentBlockParam>` no longer converts to it. The C# developer changes the list's element type, or passes a string where the instruction is plain text.

In the Java SDK v3, the blocks are `BetaSystemMessageParam.Content.SystemMessageContentBlock`. That class has three factory methods: `ofText`, `ofToolAddition`, and `ofToolRemoval`.

The non-beta system message differs in both languages: its blocks are `TextBlockParam`.